**ZDR-dependent BAAs and 30-day retention workspaces**

A Business Associate Agreement (BAA) that covers protected health information (PHI) only when zero data retention (ZDR) is used rules out sending PHI through a Claude API workspace with 30-day retention. To use PHI with a model that requires 30-day retention, contact Anthropic support or your account team about a separate HIPAA-ready organization. Don't send PHI until they confirm that it's ready.